**Workload identity federation with the Claude Code GitHub Action: which inputs do I set, and can I skip any?**

Workload identity federation lets the Claude Code GitHub Action exchange the workflow's GitHub OIDC token for Claude API access, and it has four inputs. Set `anthropic_federation_rule_id` to the federation rule ID, which looks like `fdrl_...`, and set `anthropic_organization_id` to your Anthropic organization ID. You can skip `anthropic_service_account_id` (`svac_...`), because the federation rule you create in the Claude Console already points at a service account. You can also skip `anthropic_workspace_id` (`wrkspc_...`), but only when the federation rule targets a single workspace. The workflow also needs the `id-token: write` permission.